# Questions from someone with two Claude accounts about the monthly recap

*I have a personal Pro account and a Team account at work. Why does only one show Reflect?*

Reflect is the Settings page for Claude's monthly recap, a summary of your topics and activity. The recap is offered on Free, Pro, Max and Ultra plans with memory on. Team and Enterprise plans don't have it, which explains the work account.

*My partner is also on Pro and can't see it. Is something broken?*

Not necessarily. The recap hasn't reached every account yet, so two people on one plan can see different things.

*Will my personal recap count what I did on the other account?*

No. Each account's recap is limited to that account's own activity, however many Claude accounts you use. Within one account, chats from all your devices are included.

*I ran plenty of cloud Claude Code sessions and Cowork tasks on the Pro account. Are they all read?*

They may not be. When there are many, the recap reads only the newest, and older ones can drop out. Of a long session it reads just the beginning, and in a few cases it leaves a long session out. A session that couldn't be read while the recap was being made can also be absent.

*Does checking the page often eat into my Pro allowance?*

Viewing the recap isn't counted toward usage limits. If you pick a suggestion on the page and start a conversation from it, that conversation counts like any other chat.